An aquarium's engineer has a script that turns keepers' feeding logs into daily summaries with Claude. Okta already issues tokens to the script, and she now needs to know where in the Claude Console to tell Anthropic to accept them.

The place is the Workload identity page, `platform.claude.com/keys/workload-identity`, where Workload Identity Federation (WIF) is set up. WIF lets a workload trade an Okta-signed JWT for a short-lived Anthropic access token. She clicks **Connect workload** and, for Okta, selects **Custom OIDC**.

A wizard then leads her through three tasks: registering the issuer (her Okta custom authorization server), creating a service account, and creating a federation rule, which matches Okta tokens and points them to that service account. She does not have to build these separately beforehand, because the wizard creates the resources for her.